**What do I pip install to trace Claude calls with OpenTelemetry?**

*Python project, nothing OpenTelemetry-related in it so far. Which packages do I need to see spans from the Anthropic client?*

You need two. First, install or upgrade the Anthropic Python SDK to its latest version:

```bash
pip install --upgrade anthropic
```

Since your application doesn't use the OpenTelemetry SDK yet, add it too:

```bash
pip install opentelemetry-sdk
```

That second command also gives you the console exporter, `ConsoleSpanExporter`, which prints spans while you test and is imported from `opentelemetry.sdk.trace.export`. A Python application that already uses the OpenTelemetry SDK can skip the second command and run only the upgrade. After installing, register a tracer provider, the object that creates spans and passes them to your exporter, before the first call that you want to trace.